**I believe ZoomInfo's Claude connector has separate similarity tools for people and for companies, rather than one combined tool. Correct?**

That is correct. The ZoomInfo connector for Claude lists `find_similar_contacts` and `find_similar_companies` as two distinct tools. They belong to a group of six research and recommendation tools, and the other four are `account_research`, `contact_research`, `conversation_intelligence` and `get_recommended_contacts`. Research is divided in a similar way, with one tool named for accounts and another named for contacts. ZoomInfo's listing in the Claude marketplace describes matching capabilities in its overview: deep account and contact research, lookalikes of a user's best customers, and ML-ranked contact recommendations.